# Parallel tool calls and the batch tool pattern

Tool calling lets Claude ask an application to run a function that the developer has described to it. Each request arrives as a tool use block inside an assistant message, and the application sends the result back. One assistant message can carry several tool use blocks, so Claude can run multiple tools in parallel rather than making a separate request for each one.

The Claude Academy course "Claude with Google Cloud's Vertex AI" points out that getting this behavior consistently can be challenging in practice. Its observation is made about Claude in general and is not tied to one model version. Consider a user who wants two reminders on January 1, one for "Taxes due" and one for "Doctors appointment". Ideally Claude replies once, with two `set_reminder` tool use blocks. What typically happens is that Claude issues the first call, waits for its result, and only then sends the second call in a follow-up message. The two operations could have been done simultaneously, so the extra exchange is unnecessary.

The course's remedy is the batch tool, a special tool that the developer defines and whose input is a list of other tool calls. It is openly a workaround, a way of getting Claude to make several calls at once. The pattern has four parts:

1. The developer writes a schema for the batch tool, which tells Claude that it can run multiple other tools in parallel.
2. Claude calls the batch tool with a list of tool invocations rather than calling each tool directly.
3. The application's code goes through the list and executes every call in it.
4. The application returns the combined results to Claude.